A photo-archive service already uses Amazon's Go library in the file that handles uploads. A developer adds Claude Platform on AWS to that file to generate captions, and the build breaks because two imports now claim the name `aws`.

The clash comes from two import paths with the same ending: `github.com/aws/aws-sdk-go-v2/aws` from AWS, and `github.com/anthropics/anthropic-sdk-go/v2/aws` from the Anthropic Go SDK. Giving the Anthropic package the alias `anthropicaws` lets both sit in one file.

```go
import (
	anthropicaws "github.com/anthropics/anthropic-sdk-go/v2/aws"
	"github.com/aws/aws-sdk-go-v2/aws"
)
```

Existing references to `aws` continue to point at the AWS library. The Anthropic names take the new prefix, as in `anthropicaws.NewClient(ctx, cfg)` and `anthropicaws.ClientConfig`. The Go SDK's support for Claude Platform on AWS is in beta.